A support engineer at an events company gets a ticket saying that notifications from Zoom stopped arriving at their integration overnight. She wants to see a record of what Zoom sent and what calls her app made, and she may need to adjust the app afterward.

Both jobs are handled in the Develop area of the Zoom App Marketplace portal. According to the Marketplace reference in the Zoom plugin, a partner-built Claude plugin from Anthropic's knowledge-work-plugins repository, Develop has three sections:

- **Build App** creates new apps.
- **Manage** edits existing apps.
- **Logs** shows API and webhook logs.

Her first stop is Logs, since it holds both the webhook logs and the API logs. If she finds a setting that needs changing, she opens Manage to edit the existing app. Build App is not involved, because nothing new is being created.